**Q: I have one page of material and about four different audiences who need it. Can Claude make the versions from just a photo of the page?**

Yes. In Claude Cowork, Claude Opus 5.5 can work from a single photographed or scanned page. It reads closely enough to catch small text, diagram labels and captions, then produces a finished file for each audience in the way you describe. A lesson at three reading levels is one case, but the same approach suits a training doc for different experience levels, onboarding guides for different roles, or customer docs written for different audiences. Attach the page, describe the versions you want, and Opus 5.5 returns the set.